**Zoom GraphQL still uses OAuth, right? My query is failing and I don't know where to look first.**

Yes. The GraphQL guidance in the partner-built Zoom plugin for Claude, part of the anthropics/knowledge-work-plugins repository, says that authentication for Zoom GraphQL is still OAuth. Switching from REST to GraphQL does not move you to a different authentication method. The same guidance names missing scopes as the most common failure mode, scopes being the permissions attached to an OAuth authorization. For a failing query, that makes the scopes granted to your app the sensible first thing to check against the data you are requesting.